Reading response headers from a helper in the Anthropic TypeScript SDK takes a different approach than it does for an ordinary call. The usual raw-response method, `.asResponse()`, belongs to the SDK's `APIPromise` promise type, and some helpers return something else. SDK middleware is the route when the helper is `client.beta.messages.toolRunner()`, which sits in the beta namespace. When you are working with a stream created by `client.messages.stream()`, the headers come from calling `.withResponse()` on that stream.